A dozen times a day, Olu, who builds internal tools for a city library, asks Claude Code to do the same tiny chore. He is turning it into a shortcut and wonders which setting suits work this small and this frequent.

The command-development skill in Anthropic's plugin-dev plugin has a slash command pattern named fast execution, meant for simple, repetitive commands. It needs one field in the frontmatter, the YAML block between the `---` lines at the top of the command file:

```markdown
---
model: haiku
---

Quick simple task...
```

The `model` field names the model for the command, and this pattern sets it to `haiku`. The skill's `/quick-fix` example has the same `model: haiku` line, while its `/research` and `/security-review` examples set `model: sonnet`. Olu's chore is simple and repetitive, so he adds `model: haiku` and writes his instruction below the frontmatter.